Kwame is certain his Claude Code mod handles its command: the module has a `command.run` hook for it, yet running the command yields `no answer came back`. With the hook already in place, the next thing to find is a `hook skipped` line that names `command.run`. Claude Code writes that line when it skips a hook, and it carries the reason. Kwame looks in the transcript for an interactive session started with `--plugin-dir`, or in the debug log from `claude --debug` for other interactive sessions. A mod test offers a second route: a test that runs the command fails with the same reason the skip line gives, so he can reproduce the failure there and fix what it names.